**Q: My understanding is that the Conductor plugin for Claude only tracks how a brand appears in AI search, so it's no use for ordinary search rankings. Correct?**

No, it covers both. Conductor's listing in the Claude marketplace says that its MCP (Model Context Protocol) server retrieves proprietary performance metrics on "both traditional and AI search engines". Those metrics concern three things about a brand: its visibility, the sentiment toward it and its rankings. The tagline, "Analyze your brand presence and sentiment in AI", mentions only AI, but the full description includes conventional search. It adds that the server differentiates between traditional SEO (search engine optimization) results and AI-generated responses.